One small helper function stamps the client's project onto every Claude call in a hotel guest-messaging product. It sets a single header and was written for one Amazon Bedrock API, but the product now uses three, some of them streaming.

A single header isn't enough for Enterprise Frontier Safeguards (EFS), under which each end customer is isolated in their own Bedrock project. The place for the project ID depends on the API:

- Messages reads the `anthropic-workspace-id` header.
- `InvokeModel` reads the `X-Amzn-Bedrock-ProjectIdentifier` header.
- `Converse` reads `projectIdentifier` in the body.

The streaming version of each API follows the same rule as the API itself, so the helper needs three branches, not six. Code that goes through an AWS SDK passes the ID as `projectIdentifier`. A gap here may stay hidden, because a request that names no project can be served without EFS and with no error.